A message to Claude can hold a unique file ID where raw file data would otherwise go. For example, an image block carrying a file ID can accompany the text "What do you see in this image?" The ID comes from the file metadata object returned by an earlier, separate upload call, which accepts images, PDFs, text and other files. This upload-then-reference pattern is how the Files API of the Anthropic API is used.